**Sending an undocumented parameter from the Anthropic Go SDK**

*How do I send a parameter to the Claude API from Go when the typed structs don't have it?*

Pick a request option based on where the parameter belongs. The Anthropic Go SDK provides `option.WithQuery()` for an undocumented parameter in the URL query string, and `option.WithJSONSet()` for an undocumented field in a JSON request body. Both come from the `option` package and can be passed as trailing arguments to an individual call. Here `my_field` is a placeholder for the body field you need:

```go
message, err := client.Messages.New(context.TODO(), anthropic.MessageNewParams{
	MaxTokens: 1024,
	Messages: []anthropic.MessageParam{
		anthropic.NewUserMessage(anthropic.NewTextBlock("What is a quaternion?")),
	},
	Model: anthropic.ModelClaudeOpus5_6,
}, option.WithJSONSet("my_field", "value"))
```